What most members of a Claude Enterprise organization run each day is shaped by the model that their new conversations open with. Because the choice of model directly affects spend on usage-based billing, that starting point is a lever for Owners and Primary Owners managing cost. They control it with the Default model setting, applied either organization-wide or to a particular custom role.